Someone who expects a Code session in Claude Desktop to run with no prompts at all can still be asked to approve a shell command. The case arises when a sandboxed command reads outside the working directories while `blockReadsOutsideWorkingDirectories` (the key that restricts such reads) is on and Claude Code's `sandbox.autoAllowBashIfSandboxed` (automatic approval for most sandboxed commands, off by default) is off. Under that combination, the request for approval can appear even in bypass permissions mode.